# Decision guide: Claude's Text Editor Tool or a custom tool?

An application that gives Claude an action to perform can define a custom tool or, for file work, use the built-in Text Editor Tool. The two options differ in what they cover and in how much the developer writes.

| | Custom tool | Text Editor Tool |
|---|---|---|
| JSON schema describing the tool | Written by the developer | Already known to Claude |
| Function that does the work | Written by the developer | Written by the developer |
| Example | `add_duration_to_datetime` | Viewing, editing or creating a file |

**Choose the Text Editor Tool when the job is working on files.** It makes Claude a code assistant for tasks such as analyzing existing code, writing new files and functions, modifying code, setting up test files, and refactoring across multiple files. The developer skips the schema and writes only the functions that handle Claude's requests.

**Choose it when one instruction involves several file operations.** Take a Claude 4 or later model using version `text_editor_20250728`, asked to write a function in `main.py` that calculates pi to the 5th digit and to create `test.py` to test it. Claude reads `main.py`, adds the function, creates the test file and writes the tests, issuing the text editor commands automatically.

**Choose it when the product resembles an AI-enabled code editor.** The tool fits development tools in which a user requests a code change and has it implemented directly in the file system.

**Choose a custom tool when the action is something other than file viewing or editing.** Setting a reminder or getting the current date and time calls for a tool such as `set_reminder` or `get_current_datetime`, with both the schema and the function supplied by the developer.